**Soft freeze readiness in SEP-3398**

Soft freeze, in SEP-3398 (the Model Context Protocol's Release Cycle Updates proposal, accepted 2026-10-14), is the point by which release-bound SEPs must be Final and merged. Accepted status alone is not enough. The requirement gives SDK maintainers a concrete specification to implement and test, and it keeps specification text or conformance work from competing with bug fixes during stabilization. Early SDK implementation reduces that risk, but SEP finalization does not depend on every SDK having implemented the proposal.